**Q: Some events in my Managed Agents session history have a null `ProcessedAt`. If my tool confirmation is listed there, that call counts as answered, right?**

Only if the event has a `ProcessedAt` value. When a C# client reconnects to a Claude Managed Agents session (beta, under `client.Beta`) and scans the history to find tool calls still waiting, it should ignore every event with no `ProcessedAt`. A tool confirmation in that state is queued and can still be dropped.

There is a second half to the rule: don't add those events to your set of handled event IDs. After the scan you read the new stream and skip the IDs you have handled, so marking an unprocessed event as handled would make your loop pass over it there.